During a screen-shared demo, the founder of a plant-care subscription app enables automated session review for her agents and promises the team results "in a second." The page shows no findings, and a colleague suggests switching it off and on again.

Nothing needs fixing. In self-hosted Claude Managed Agents, a risk detection check can take several minutes, and the console's **Risk detection** page displays **Check running** until it ends. That label means the check is still in progress. Once it finishes, the page shows one row for each risk and agent, with high risk first.

An actual problem looks different: the page shows an error, and the risk detection troubleshooting guide is the place to go. While the label reads **Check running**, she can move on with the demo and return to the page a few minutes later.